**SEP-1330: what the validations covered**

The validations in SEP-1330, the Model Context Protocol (MCP) proposal on elicitation enum schemas created 2025-08-11, spanned five schema varieties:

- legacy single selection with titles
- single selection without titles
- single selection with titles
- multiple selection without titles
- multiple selection with titles

A titled variety gives each enum value a separate display name, while an untitled one lists only the values. For each of the five, the example schema was tested with one correct selection and one incorrect selection.